**Q: I came across "Mailchimp Skills – Automations.app" in the Claude marketplace. What is it, and how much does it cover?**

Mailchimp Skills – Automations.app is a plugin listed in the Claude marketplace, and it bundles 12 skills for working with Mailchimp. Those skills span audience and consent, segmentation, email campaigns, automation flows, ecommerce, experiments, reporting, deliverability and Marketing API planning. The Marketing API planning is described as read-only. Among the included skills are `mailchimp-ab-testing` for email experiments, `mailchimp-account-audit` for account reviews, `mailchimp-audience-architecture` for organizing contacts, `mailchimp-automation-flows` for lifecycle messaging, `mailchimp-campaign-drafts` for writing emails and `mailchimp-contact-import-qa` for preparing contact imports.